Brandon highlights a function name in Claude Code, presses the up arrow, and the highlight vanishes. Later he presses `Esc` to stop a response and the highlight survives. He wants to know the rule.

In the normal prompt view of fullscreen rendering, a research-preview mode of Claude Code, the key decides what happens to an active selection. `Esc` does its usual job, such as interrupting the running response or dismissing an open dialog, and leaves the selection highlighted. `PgUp`, `PgDn`, `Ctrl+Home`, and `Ctrl+End` keep it too. So does an arrow, `Home`, or `End` key pressed with `Shift`, with `Alt` or `Option`, or with `Cmd`, `Win`, or `Super`.

Any other key clears the selection, including plain arrow keys, `Enter`, and typed characters. The exception is a key bound to the `selection:clear` action, which always clears it.